**Q: One of my subagents spawned its own subagent in Claude Code for VS Code, and it's taking too long. I can't find Run in background for it. Can I cut it short?**

You can stop it, though the Claude Code VS Code extension won't offer **Run in background** there. That action appears only for subagents that the main agent spawned. A nested subagent, which branches from another subagent in the agent map, doesn't get it.

To end the nested subagent early, click its row in the agent map, then click **Stop agent** on its card. A subagent that was waiting for it then continues.